Support queues in which tickets rarely resemble one another pose a problem for a fixed Claude prompt. Examples do more than anything else to improve ticket classification, yet covering that much variety may take more of them than one prompt can reasonably include. A workaround is to keep a dataset of examples outside the prompt and pull in only those most relevant to the incoming request. The tool for this is a vector database, queried with similarity search.